The SDK environment worker (`EnvironmentWorker` in Python, TypeScript and Go) emits OpenTelemetry spans for the tool calls it runs in a Claude Managed Agents self-hosted sandbox. Two conditions must hold for this tracing to work. First, a tracer provider has to be registered in the worker's own process. Second, the sandbox has to be able to reach your tracing backend over the network, whose egress rules you control in a self-hosted environment.